**Q: I have several Claude Code hooks on the same event. My understanding is that they run at the same time rather than one after another. Is that so, and is there a time limit?**

Your understanding is correct: when multiple hooks match an event, Claude Code runs them in parallel. If two of those hooks specify identical commands, the duplicates are removed automatically. There is a time limit as well. Hooks have a default timeout of 60 seconds, and that value is configurable per hook, so one slow script can be given a different timeout without changing the others.